**Permanently retiring an MCP tunnel**

A developer who has finished with an MCP tunnel for good can archive it through the Claude API, and the step has no undo. The request is a POST to the tunnel's path with `/archive` appended:

```
POST /v1/tunnels/{tunnel_id}/archive
```

This operation is named Archive Tunnel. Because it is part of the research-preview Tunnels API, it needs `anthropic-beta: mcp-tunnels-2026-06-22` and can change with no deprecation period.